On a train with patchy Wi-Fi and a work VPN running, Haruto types a long, careful request to Claude and sends it. A notice appears: "Your new session couldn't start". He worries that ten minutes of writing are gone.

They aren't. When a Claude Code cloud session fails with this notice, the prompt goes back into the box it was sent from. What Haruto does next depends on the cause. For a lost connection, he checks his internet connection along with any VPN or proxy he uses, and then sends the prompt again. For a server error, he waits a moment before resending. If the notice reappears after that retry, he checks status.claude.com.